# How to handle a message from Claude Duet

Claude Duet (research preview) is a proactive agent that watches your connected apps and messages you with a morning brief, task updates, things it noticed, and requests for approval. Work through these steps when a message arrives.

1. **Read before you approve.** Go through any draft or approval request in full before you confirm it. During the research preview, Claude Duet can get things wrong. It may misread a thread, or it may miscalibrate what is urgent.

2. **Trace numbers and summaries to their origin.** When Claude Duet gives you a figure or a summary, it tells you which email, file, or spreadsheet it came from. Open that item and verify what it reported.

3. **Say what you want more or less of.** You can tell Claude Duet which things you want to hear about and how often. To cut a category of update, you could write:

   > "Leave newsletters out of my updates. I only want to hear about email that needs a reply from me."

   To get more of something useful, you could write:

   > "Good catch. Whenever a date changes, tell me, and also tell me what else it affects."

4. **Allow for the gaps between checks.** Claude Duet looks at your accounts at set intervals. Something urgent can arrive between two checks, and Claude Duet can miss it. A quiet thread therefore doesn't prove that nothing urgent has come in, so look at the account yourself when you are waiting on something time-sensitive.